**Several Claude Code mods are running and the debug log shows `refused to the engine`. How can I tell if mine is the culprit?**

Read the text in parentheses. When a mod's `settings.read` hook refuses Claude Code's request for settings by returning `{ deny: reason }`, the debug log prints that hook's reason:

```text
settings.read: refused to the engine (engine: $.settings.read: <reason>); the settings' own values stand
```

Copy the reason and search your mod's code for it. A match means your own hook refused the request. No match means you should look at your other mods next, turning them off one at a time. Either way, while the line appears Claude Code has discarded every hook's value for settings.